**Q: Our Claude API conversations run very long. Is there a server-side way to drop old content, and how does it interact with prompt caching?**

Context editing does this: in a long conversation it clears older content on the server, so the model has less input to read. The interaction to plan for is that each clear restarts the prompt cache at that point. Frequent small clears therefore mean frequent restarts, so clear enough at once to make each restart worth it.

This still compares well with trimming history in your own client on every turn, which restarts the cache every turn, while context editing restarts it only when it clears. Since the model loses sight of the cleared material, check its recall on your eval with cases that depend on earlier parts of the conversation.